**`claude -r "<session>" "query"`**

Claude Code's `-r` flag resumes one particular session. The first quoted argument identifies the session, and either its ID or its name is accepted there. The second quoted argument is the query for the resumed session.

```bash
claude -r "auth-refactor" "Finish this PR"
```

Here the session is identified by the name `auth-refactor`, and "Finish this PR" is the query. This differs from `claude -c`, which continues the most recent conversation in the current directory.